An Owner or Primary owner of a Claude Enterprise organization who wants prompts screened by an HTTPS security server before inference has a defined set of jobs. The feature has to be allowed for the organization, and the server, run by the organization or its vendor, has to be set up and tested. Decisions are needed on what gets checked and on how failures are handled, and verdicts have to be enforced. These jobs, which need the `organization:manage` permission in claude.ai, make up the configuration of Inference hooks.